**What is `@JsonProperty` actually for on a structured outputs class in the Claude Java SDK? I see it sprinkled around our codebase.**

It does two jobs when the SDK derives a JSON schema from your class. First, it includes a non-`public` field or getter, which the SDK otherwise leaves out. Second, it marks a getter whose name doesn't follow the `getMyValue()` convention.

```java
static class Ticket {
    @JsonProperty
    private String category;

    private int priority;

    @JsonProperty
    public int priority() { return priority; }
}
```

The annotation on `category` brings a `private` field into the schema, and the one on `priority()` covers a non-conventional getter name. It can't control optionality, though: the SDK ignores the `false` in `@JsonProperty(required = false)`, since class-derived schemas mark all properties as required.